**Q: We have a HIPAA-ready Enterprise plan, CMEK, and ZDR for Claude Code all at once. Which one decides whether Security posture comments work?**

The setting that blocks comments wins. On a HIPAA-ready Enterprise plan, attestation comments (written answers saved with an attestation on the Security posture page in claude.ai) usually cannot be saved. If you have a data-handling setting with that effect, it applies even when you also use customer-managed encryption keys (CMEK) or zero data retention (ZDR) for Claude Code.

Attestations are still stored on such a plan. Anthropic stores the fields, including the control, the value, and the account of the person who attested. Any comment that was saved is stored as well.